**40 pages of fixed policy text, then a marked block with an order number. Why zero reads?**

*The policy never changes, so I expected Claude to reuse at least that much.*

Claude's prompt cache never stored the policy by itself. Cache writes occur only at the breakpoint, the block that carries `cache_control`, and the entry is matched by a hash of the prefix up to and including that block. Your order number differs per request, so the prefix hash never matches.

The lookback, the backward search for an earlier entry, doesn't rescue you. It finds only entries that previous requests wrote at their own breakpoints, and it does not discover stable content sitting behind one. Timestamps and the incoming message cause the same failure. Mark the last block of the policy text so an entry gets written there.